**Q: Quick check on the merchant agent in anthropics/commerce-agents: if `analysis_model` is `None`, the analysis call just uses my main model?**

Yes. On `MerchantAgentConfig`, in `merchant_agent/config.py` of Anthropic's anthropics/commerce-agents, `analysis_model` names the model that runs the delegate, and `None` means `model` is used.

The delegate is the second model call, a `DelegateExtension`, and the merchant agent's built-in instance is `run_analysis`. The `model` field belongs to `BaseAgentConfig` in `commerce_common/config.py` and runs the turn loop. With `analysis_model` at `None`, one model therefore runs both the turn loop and the delegate. Give `analysis_model` its own value when you want a different model for the delegate.